Two things must travel with each Admin API request that manages Claude Enterprise members, invites, groups or roles: an Admin API key and a version header named `anthropic-version`. A cURL caller sends both by hand, with the key in `x-api-key`. Anyone using the SDK or the `ant` command-line tool skips that work, since these add both automatically. The only setup step is storing the Admin API key in the environment variable `ANTHROPIC_API_KEY`.